**Q: I figured the add-to-cart button route in the commerce-agents telecom API takes anything in the catalog, plans included. True?**

A: It doesn't. In the telecom example of Anthropic's anthropics/commerce-agents repository, the add-to-cart button route in `api/main.py` is limited to devices and add-ons. That same file defines two demo profiles, the subscriber `demo-user` and the prospect `demo-user-2`. It also sets up in-process memory seeded from `data/memory-seed.json` and serves `GET /api/account` for the storefront chrome. The merchant side has its own file, `api/merchant.py`, which provides the overview's `today_snapshot` and the portal's `/base` read for the ACME Mobile demo carrier.